Someone who needs to manage API keys, change workspace settings, or administer Claude Console for a Claude Enterprise organization has to be an Owner or Primary Owner. The same restriction holds for Compliance API settings and for security-key administration. These tasks fall outside the admin permissions set on the Permissions tab of a custom role, so giving a member those admin permissions doesn't unlock them.